**Checking what Anthropic did about flagged messages**

A refused message, an emailed warning and a suspension of the entire organization are the three measures Anthropic can record on a compliance review case. In the Claude API's beta `GET /v1/compliance/review/cases` response they appear as objects of type `refusal`, `warning_letter` and `organization_banned`, ordered from oldest to newest. The list can grow after the case has been sent. It also keeps entries that Anthropic has since lifted, so an entry does not show that the measure is still in force. The field is `enforcement_actions`.

```json
"enforcement_actions": [{ "type": "organization_banned" }]
```